**Are fixed values like `enum` lists in a Claude strict tool treated as request data or as schema? Asking because of the PHI rule.**

They count as schema. In strict tool use on the Claude API (`strict: true` on a tool), `enum` values and `const` values belong to the `input_schema`, which gets compiled and cached for up to 24 hours since last use. That cached schema does not get the protections for protected health information (PHI) that prompts and responses get, so neither `enum` nor `const` values may contain PHI. A generic list, such as this Python property definition, holds none:

```python
"passengers": {
    "type": "integer",
    "enum": [1, 2, 3, 4, 5, 6, 7, 8, 9, 10],
}
```

The feature is HIPAA eligible only when PHI stays in message content.